# Troubleshooting: An Agent Mishandles `create` and `get` Tools on an MCP Server

**Setup.** A Model Context Protocol (MCP) server represents one long operation as two tools: `create` starts a job, and `get` returns its status or result later. The agent is expected to poll `get`. The MCP Tasks proposal SEP-1686 (created 2025-10-20) recorded failures with this arrangement, without naming the models involved.

**Symptom 1: the agent says it is "waiting" and stops.** With a deep research tool, the agent sometimes called `get` a single time and then ended its conversation turn. It could not continue until a new user message arrived. A side effect fell on the server: nobody could predict when the client would come back for the result, which made expiration times hard to set.

**Symptom 2: the agent uses a job name that does not exist.** One team working on code migration tools had to debug a model that hallucinated job names whenever it had not listed them first. Checking that every tool in a large toolset is free of this problem proved time-consuming and error-prone.

**Partial workaround.** Giving the model a `wait` tool gets around the first symptom. The cost is that the model can do nothing else concurrently while it waits.

**What SEP-1686 offered.** The proposal introduced tasks, which wrap a request and carry a task ID for polling and later retrieval. For deep research, it supported deterministic polling of a tool call's state, so that the result could be fetched immediately and deleted from the server. Telling the model that a result is ready remained the host application's concern.

**Version note.** SEP-1686 is a historical record of the experimental tasks feature in the `2025-11-25` specification. The draft specification places tasks in the `io.modelcontextprotocol/tasks` extension (SEP-2663).